## In-app Google sign-in and collector authentication

In-app Google sign-in is an exception to token reuse in Claude Code in the terminal. Even when **Collector authentication** in the Enterprise Admin Console is **Reuse the inference credential**, Claude Code doesn't reuse the Google token, so the organization's OpenTelemetry collector gets no token from the session. An administrator who needs to send the collector a credential sets an **OTLP headers helper script** in the console and installs it on each computer.